Training knowledge may be stale or wrong, so Claude is barred from using it to fill gaps in a tear sheet's financial data; only the S&P Global tools may supply the numbers. Anything those tools don't return stays visible in the document as "N/A" or "Not disclosed" instead of disappearing without notice. These are the first two of ten Data Integrity Rules, which take precedence over all other instructions in the tear-sheet skill of the S&P Global plugin in anthropics/financial-services on GitHub.